An astronomy club's observing-plan assistant is trialing Claude Fable 5.2 beside Claude Fable 5.1. Its load balancer picks a model at random on every turn, so a single chat may bounce between the two.

Each direction behaves differently. Claude Fable 5.2 reads the thinking blocks (stored reasoning) that Claude Fable 5.1 produced, so a chat moving from `claude-fable-5-1` to `claude-fable-5-2` keeps its earlier reasoning. Claude Fable 5.1 can't read Claude Fable 5.2's blocks, so a move back loses the reasoning in them.

No error marks that loss. The API drops the blocks the older model can't read, the request succeeds, and the dropped input tokens aren't billed. Claude Fable 5.1 then works without that reasoning. Assigning one model per chat instead of per turn avoids the backward move, and chats can still be upgraded to Claude Fable 5.2 midway.